A crossword publisher is running a side-by-side trial of its clue-writing assistant on Claude Opus 5.6 and Claude Haiku 4.5, using identical multi-turn scripts. The developer wants both models to receive history handled in the same way, so the comparison is fair.

Identical requests don't achieve that, because default thinking preservation on the Claude API varies by model class. Without further configuration, Claude Opus 5.6 keeps all prior thinking, while Claude Haiku 4.5 keeps thinking only for the turn in progress.

Code that runs across multiple model classes should include the `clear_thinking_20251015` strategy and set `keep` explicitly, not rely on the per-model default. The strategy manages `thinking` blocks from earlier assistant turns and overrides whatever the model would otherwise do. It belongs to context editing, which is in beta, supports both models, and needs the beta header `context-management-2025-06-27` on each request.